A grey header with whitesmoke Helvetica-Bold text at size 14 and bottom padding of 12, beige body rows, centered cells and a black grid over the whole table: that is the look of the quarterly sales table that Anthropic's pdf skill builds in its advanced reference, REFERENCE.md in anthropics/skills. The color values come from `reportlab.lib`'s `colors`, and each property is one tuple inside a reportlab `TableStyle`, grouped below by the cells it targets.

```python
from reportlab.platypus import TableStyle
from reportlab.lib import colors

TableStyle([
    # header row
    ('BACKGROUND', (0, 0), (-1, 0), colors.grey),
    ('TEXTCOLOR', (0, 0), (-1, 0), colors.whitesmoke),
    ('FONTNAME', (0, 0), (-1, 0), 'Helvetica-Bold'),
    ('FONTSIZE', (0, 0), (-1, 0), 14),
    ('BOTTOMPADDING', (0, 0), (-1, 0), 12),
    # body rows
    ('BACKGROUND', (0, 1), (-1, -1), colors.beige),
    # all cells
    ('ALIGN', (0, 0), (-1, -1), 'CENTER'),
    ('GRID', (0, 0), (-1, -1), 1, colors.black)
])
```